Oskar teaches programming and wrote a Claude Code mod that counts how many practice exercises he has reviewed. He kept the count in a variable, then began noting it on paper so that he could carry it from one session to the next.

The mods API has a place meant for this kind of data. Every hook receives the API as `$`, and its `$.store` namespace is a JSON key-value store that belongs to the mod's own plugin. Values in it are kept between local sessions on the same machine, so Oskar can save the count under a key on Monday and find it in Tuesday's session on that laptop.

That statement covers local sessions on one machine. How long values last, locally and in Anthropic-hosted cloud sessions, has its own rules, which Oskar should check before relying on the count there.